**Q: Do interactive connectors work on my phone, or only on desktop?**

Interactive connectors, which show a live app inside a Claude conversation, are available for all users on Claude, Cowork, Claude Desktop and Claude for iOS/Android, so your phone is covered.

Some parts of the feature have narrower reach, though. The side panel, full-site views, and the ability to open or pin an interactive connector from Claude's navigation aren't available on Claude Mobile yet. Those three are rolling out on the web and in Claude Desktop, and only to accounts with the new Claude experience. If you don't see them on a computer either, your account may not have received the rollout.